**Clearing a `billing_error`**

`billing_error` is the Claude API error type for HTTP 402, and it flags an issue with your billing or payment information. Where you look depends on how you access Claude. The usual place to review payment details is the Claude Console at https://platform.claude.com. If you use Claude Platform on AWS, check them in AWS Marketplace instead.